**My team still treats MCP Apps as an unfinished proposal with no stable spec. Is that accurate?**

That view is out of date. The initial stable MCP Apps extension specification was published on 2026-01-26. Two days later, on 2026-01-28, SEP-1865, the foundational proposal for MCP Apps, was marked Final.

The order is worth noting when you cite dates: the stable specification came first, and the Final status of SEP-1865 followed. MCP Apps is the official extension for interactive user interfaces over the Model Context Protocol (MCP), and SEP-1865 had been proposed on 2025-11-21, about two months before those January 2026 milestones.